Ports open on a Kubernetes node must be shut on that node when the cluster hosts Claude Managed Agents sandboxes. Two things make this the operator's job. Traffic between a pod and its own node is always permitted by Kubernetes, and rules based on address ranges are not applied to cluster nodes by most policy engines. Pod-to-node traffic thus lies outside the reach of the policies that the `cma-sandboxes` Helm chart installs.